In the Java and PHP SDKs it is `maxTokens`, in C# and Go `MaxTokens`, and in Python and raw JSON `max_tokens`. On a Claude API request for on-demand compaction (beta header `compact-2026-09-04`, parameter `compaction: {"type": "summarize"}`), this value limits everything the call produces, so thinking that happens before the summary draws on the same allowance. Hitting the limit means no summary comes back. Claude Opus 5.6 produces lengthy summaries and needs 16,000 or more. At `xhigh` or `max` effort, that model needs 64,000 or more, and the response should be streamed.

```python
import anthropic

client = anthropic.Anthropic()
history = [{"role": "user", "content": "Help me name the entities in a recipe app."}]

response = client.beta.messages.create(
    model="claude-opus-5-6",
    max_tokens=16000,
    betas=["compact-2026-09-04"],
    messages=history,
    compaction={"type": "summarize"},
)
```